A retro scoreboard showing 4 pickleball wins and 2 losses, a countdown showing 31 days to a launch with three tasks remaining, a next-meeting card with a Join button, and an Android list of store orders that can be scrolled and questioned through Claude: these were the four samples used to illustrate widgets made with Claude when Anthropic announced the beta feature on December 14, 2026. Reusing Anthropic's prompts is a valid starting point, but Anthropic cautioned that a user's own Claude widgets may not look the same as the samples.